Among the Linked billing (beta) refusal codes, `user_profile_not_billable` can point to the customer's Claude organization rather than to your request format. It can mean that the organization linked to the user profile can't be billed, and a missing billing setup is one example. The Claude API refuses the request in that case and doesn't charge you in the customer's place. On `/v1/messages`, read the code from `error.details.error_code`.